**`model.effort` in `anthropic_beta_bedrock_agent`**

`model.effort` is an optional attribute of `anthropic_beta_bedrock_agent`, the Anthropic Terraform provider's resource for a Managed Agents agent on Amazon Bedrock. It sets how hard Claude works on each inference call. The level is chosen with one of five nested attributes: `low`, `medium`, `high`, `xhigh` or `max`. None of them has fields of its own. If `effort` is left out, the model's default level applies, if the model has one.

```terraform
model = {
  id     = "us.anthropic.claude-sonnet-5-5"
  effort = { high = {} }
}
```